A freelancer is designing the join screen of a Windows app for a chess club's online lessons. She must decide which details the app has to supply before connecting and which box a member may leave empty.

Joining in the Zoom Video SDK for Windows goes through `joinSession`, which takes a `ZoomVideoSDKSessionContext` structure. Three of its fields are required: `sessionName`, `userName` and `token`, which holds a JWT token. `sessionPassword` is optional, so it is the one entry that may stay empty. All four are `const zchar_t*`.

```cpp
ZoomVideoSDKSessionContext context;
context.sessionName = L"chess-lesson";
context.userName = L"Mara";
context.token = jwtToken;
IZoomVideoSDKSession* session = sdk->joinSession(context);
```

Here `jwtToken` stands for the app's token string. The Windows API reference in the partner-built Zoom plugin, from Anthropic's knowledge-work-plugins repository, marks these fields as required or optional.